A nightly job written by an operations engineer aborts whenever a tool server isn't listed as connected at startup. It has been stopping on nights when the server turns out to be fine.

The job uses the Claude Agent SDK and reads the `init` system message, which lists the status of each Model Context Protocol (MCP) server. The status it trips over is `"pending"`, which is not a failure on its own. It can mean three things. The server may not have connected yet, its tool list may have been served from the cache, or the connection deadline may have expired. A server in the last case reports `"pending"` or `"failed"` depending on timing.

The job should treat `"failed"` and `"needs-auth"` as unusable, and check pending servers again later with `mcpServerStatus()` in TypeScript or `ClaudeSDKClient.get_mcp_status()` in Python.